Every request blocked, or every request passing with no inspection: one of these two states follows a run of sustained failures that are attributable to a Claude Enterprise organization's AI security server. Which one depends on the organization's failure handling setting, applied across the board because Anthropic has stopped asking the server for allow or deny verdicts. This mechanism is the Inference hooks circuit breaker, and it can reset on its own once verdicts come back from the server.